A graduate student clones a sample project so she can chat with her research agents, then types "help me set this up" to Claude. She has not said whether she will use a desktop app, a terminal or a browser, and the setup differs between them.

The CLAUDE.md of the Managed Agents MCP server (TypeScript) quickstart, in anthropics/claude-quickstarts, tells Claude how to handle this. After invoking the `/claude-api` skill, Claude is to read `./skill.md` and walk the user through it. Its first question should be which client she is targeting.

Her answer picks the checklist. Claude Desktop or Claude Code take the stdio path. claude.ai takes the path of HTTP, deploy and connector. Claude then follows the checklist for the chosen path.